**`sandbox.filesystem` in Claude Code**

`sandbox.filesystem` controls which paths sandboxed commands in Claude Code can read and write. It is an object that holds five path arrays, `allowWrite`, `denyWrite`, `denyRead`, `allowRead`, and `ask`, and two Booleans, `allowManagedReadPathsOnly` and `disabled`. The arrays widen or narrow access, and `disabled` turns filesystem isolation off. The key can go in user, project, local, or managed settings. It is unset by default, so the default read and write limits apply.